**Q: What's the cwc-makers plugin for?**

cwc-makers handles onboarding for the Code-with-Claude Makers Cardputer kit (claude.com/cwc-makers), which uses the M5Stack Cardputer-Adv device. It is one of Anthropic's own plugins in `claude-plugins-official`, the plugin marketplace for Claude Code, and it lives in that repository's `/plugins` folder, which holds the plugins that Anthropic develops and maintains.

Onboarding here means getting the device from first plug-in to a working state. You connect the Cardputer-Adv over USB-C and type `/maker-setup`, and Claude detects the device, flashes its firmware and installs a bundle of starter apps.